`app/prompts/router.md`, the router's prompt in the support-desk example of anthropics/single-agent-loop-kit, was edited in two ways by variant v1 of the "as-tool" example run. Diagnostics was taken off the prompt's list of specialists. One paragraph was added that tells the router to call the `diagnose_device` tool, which runs the `diagnostics` subagent, and to ask for a serial number when it is missing.